`futures.wait` with `return_when=futures.FIRST_COMPLETED` lets a Python async tool loop for the Claude Messages API collect finished background calls. It blocks until one call finishes or the timeout passes. The loop then goes through `running`, its dict of futures keyed by `tool_use_id`, and removes every future that is done:

```python
futures.wait(running.values(), timeout=seconds, return_when=futures.FIRST_COMPLETED)
for tool_use_id, future in list(running.items()):
    if not future.done():
        continue
    del running[tool_use_id]
```

Each removed future gets a final `tool_result` block.